When Claude builds a company profile slide for an investment banking pitch book, it has a worked example to draw layout ideas from, while the color scheme is supposed to match whichever company is being profiled. That example is a Nike profile stored at `examples/Nike_Strip_Profile_Example.pptx`. The pointer to it comes from fsi-strip-profile, the strip profile (company profile) skill in the investment-banking plugin that Anthropic publishes in the anthropics/financial-services repository on GitHub.